**Will eager input streaming speed up `code_execution` or `web_search`? And does it help my non-streaming calls at all?**

No on both counts. `eager_input_streaming` is a Claude API tool field that turns off buffering of a user-defined tool's input during streaming, and these cases fall outside that purpose.

On server tools such as `web_search`, `code_execution`, and `mcp_toolset`, it is not a valid field, so don't include it. On non-streaming requests the API ignores it, and it shouldn't be set there either. The field belongs on tools that you define yourself, in requests made with `client.messages.stream(...)`, `stream=True`, or the tool runner (beta) with streaming on, and only when your client can deal with invalid JSON.